A new teammate at Firecrawl can tag Claude in Slack without any local setup, because shared instructions and tool access belong to each channel. The first channels to get this were support, engineering and the one for Firebrain, the company's internal collection of knowledge, skills and tools; GitHub and read-only BigQuery analytics were connected afterward. Anthropic's case study describes this as Firecrawl's rollout of Claude Tag, its agent for team channels.